Before an upgrade to 0.20.0, a developer at a garden-center chain wants her plant-care agent's servers to talk straight to the database instead of through PgBouncer, the connection pooler she runs in transaction mode. She has two sets of configuration files for self-hosted Claude Managed Agents on Kubernetes, old and new, and isn't sure which to edit.

Both need the edit. A direct connection means pointing the servers' connection string, `database.url` on Kubernetes, at the database itself. Changing the old release's files as well as the new release's files ensures that a rollback also connects directly. This is an exception to the usual rule of changing settings only in the new release's files.

Editing and applying are separate. After both sets are changed, she applies the change only to the release that is running now. Requests can fail during the switch, so she picks a quiet time.